`anthropic_federation_issuer` is a data source in the Anthropic Terraform provider, which is in public beta and installs from the source address `anthropics/anthropic`. It represents a registered external OpenID Connect (OIDC) identity provider, or IdP. The record describes an IdP that the organization trusts for the jwt-bearer grant defined in RFC 7523. Because the provider is beta pre-release software, breaking changes may require updates to a configuration that uses it.

```hcl
terraform {
  required_providers {
    anthropic = {
      source = "anthropics/anthropic"
    }
  }
}

data "anthropic_federation_issuer" "example" {
  federation_issuer_id = var.federation_issuer_id
}
```